**How a corporation in Japan receives input tax credits on Anthropic services**

A corporation that pays the 10% Japanese consumption tax (JCT) on Anthropic services, charged from April 1, 2026, can receive input tax credits, provided that the corporation is itself subject to consumption tax. Its tax representative is the person to ask about the specifics. The means of obtaining those credits is the qualified invoices that Anthropic issues.